An office administrator arranges travel for a small engineering firm, and her director has asked her to explain in one sentence why she wants to add a hotel search to Claude. She needs a short statement of purpose and wants to be clear about whose claim it is.

The Trivago listing in the Claude marketplace supplies that sentence about the trivago MCP server: "In simple terms, it gives AI assistants an efficient way to help users find the right stay at the right price." The claim belongs to the listing, and she can attribute it that way. The listing also describes what stands behind it. The server searches hotels and other accommodations by travel dates and location, and it returns tailored options with prices from multiple booking sites, along with photos, key details and links.